Product tags in a secondhand bookstore's catalog are written by Claude Haiku 5.5. The shop owner asks the freelance developer for something official to read about that model, and all the developer has on hand is a few lines of personal notes and an old link about Claude Haiku 4.5.

The document to send is the Claude Haiku 5.5 System Card, which contains Anthropic's detailed documentation of Claude Haiku 5.5. It is at https://www.anthropic.com/document/claude-haiku-5-5-system-card. The path begins with `/document/`, which the Haiku 4.5 address (https://www.anthropic.com/claude-haiku-4-5-system-card) lacks, so swapping the digits in the old link does not produce the listed address. If the link gets lost, the Claude Platform "Model cards" page at https://platform.claude.com/docs/en/resources/overview lists the card by its title.